**Questions and answers: everyday changes in Claude Code 2.1.341 and 2.1.345**

*Why did compaction get faster?*
Claude Code 2.1.341 removed the draft step. `/compact`, auto-compact and `/rewind` write the summary directly.

*Is the `/autocompact` size remembered?*
Since 2.1.345, Claude Code on the web saves the size for most later cloud sessions on the same model. In a terminal or VS Code this needs v2.1.340 or later.

*How long does a finished agent stay ready?*
While the agents view is open, usually up to 4 hours. Before 2.1.341 it was one hour.

*Can fast mode be switched from Remote Control?*
Version 2.1.345 put a Fast mode switch in the model menu at claude.ai/code. It shows in sessions where fast mode is available and requires v2.1.340 or later.

*Can Claude see what ran in the VS Code terminal?*
Yes. Tools added in 2.1.345 let Claude view recent terminal commands with their output and list open tabs. A permission rule can make either tool ask, or turn it off.

*Why does Bash on Windows refuse some commands?*
From 2.1.341 it refuses most commands whose backslashes were doubled by a `PreToolUse` hook. Remove that hook, because it has been unnecessary since 2.1.340 and can lead `rm` to delete the wrong files. The same release made Bash commands on Windows ask before they write, move or delete system files and shortcuts (`.lnk`).

*How does a gateway that needs a short-lived token get one?*
Use `customHeadersHelper`, added in 2.1.341. It is a setting for a command that adds HTTP headers to model requests.